**Our network policy is enforced by Amazon VPC CNI. I assume I just copy the endpoint's port into `apiServerPort` like anyone else when configuring the self-hosted Claude Managed Agents egress gateway?**

No, that setup differs in two ways. With Amazon VPC CNI enforcing network policy, keep `egress.gateway.apiServerPort` at `443` instead of changing it. You also need an additional entry in `egress.gateway.apiServerCIDRs`. Run this:

```bash
kubectl get service kubernetes -n default
```

Take the address in the `CLUSTER-IP` column and add it to the list with a `/32` suffix, alongside the cluster's API endpoint. Both settings live in `cma-values.yaml`, which configures the sandboxes' side of the gateway, the proxy that sandboxes use to reach the internet.